**How do I get the Claude Code Discord bot to show that it has seen a message, and how do I turn that off later?**

Use `ackReaction` in the Discord plugin's `~/.claude/channels/discord/access.json`. Its value is the reaction the bot adds to a message when it receives it, serving as a "seen" acknowledgment:

```json
"ackReaction": "👀"
```

Setting the value to an empty string disables the reaction. Both changes can be made from your session without opening the file:

```
/discord:access set ackReaction 🔨
/discord:access set ackReaction ""
```

Unicode emoji work directly as the value. A custom server emoji needs the full `<:name:id>` form.